**`/powerup` and `/buddy` in Claude Code**

`/powerup` is a Claude Code command added in version 2.1.90. It offers interactive lessons that teach Claude Code features with animated demos. `/buddy` arrived in version 2.1.89 and was announced for April 1st. It hatches a small creature that watches the user code.